**Q: My platform team wants to trial the self-hosted version of Claude Managed Agents next sprint. What's step one for getting our hands on it?**

Talk to your Anthropic account team. When self-hosted Claude Managed Agents launched on November 12, 2026, contacting the account team was how an organization requested access.

It helps to be clear about what you're asking for. Self-hosted Claude Managed Agents means running the entire Managed Agents service on your own infrastructure and storing agents, sessions, and session history there. That is broader than self-hosted sandboxes. The server sends model requests to the provider that you choose, with Anthropic as the default.